**"Couldn't verify your organization's policy for remote control"**

Claude Code shows this message when it fails to fetch your organization's policy and has no saved copy on the machine to fall back on. Remote Control, which connects a browser or the Claude mobile app to a local session, is kept off until Claude Code confirms that the organization allows it. Usual triggers are starting offline, starting before a VPN connects, or a proxy that interferes with the request. On a slow connection, it can also show while the first request is still in flight.